A junior bookkeeper is asked to show her manager which account each crypto transaction will be debited and credited to before anything reaches the company's ERP, its accounting system. The export that lays this out is the TRES Finance ERP Pre-Sync report, API type `PRE_SYNC_JOURNAL`, in the ERP Reports category of the tres-report-advisor catalog in the TRES Finance plugin for Claude Code.

It comes with 2 tabs: Chart of Accounts Summary, and raw_data with 58 columns. She can identify each entry by TX Hash, Date and Classification, then read Debit Account, Credit Account, Debit Amount and Credit Amount. The key columns also include Configuration Status, Missing Account Flag, Fiat Value and ERP Document Type.